Twelve counterparties must agree before their contracts can move to the buyer, and Amara, a junior in-house lawyer, has to get letters out to them. The tool that lists those counterparties seems like the natural place to ask for the drafts.

That tool, the integration-management skill in Anthropic's corporate-legal plugin, says that it does not draft consent request letters or novation agreements. It names two producers for those documents: the written-consent skill or outside counsel. Amara should take the drafting to one of them.

The integration-management skill is the program management layer for post-closing legal work, tracking what is done, due, blocked or waiting on a decision. When a counterparty answers one of Amara's letters, she records the result by running `/corporate-legal:integration-management --update` and telling Claude what changed.